**Q: I'm tired of telling every Claude Code session which branch to target. Does a project help, or will I repeat myself for each thread there too?**

You state it once. A Claude Code project is an ongoing conversation where Claude starts a thread for each task, and every new thread starts with the project's instructions. Put a rule such as which branch to target into those instructions and it reaches all the new threads that Claude starts, with no need to restate it for each task.

Claude Code Projects is in public beta on Pro, Max, Ultra, Team, and Enterprise plans.